A user whose Claude Code mod (a plugin running code inside Claude Code) has hooks that never fire can check whether the built-in guard skipped them. On v2.1.299 or later, a note lists skipped hooks such as `classic.Stop` or `prompt.section` under the names the mod used when registering them. Its absence isn't proof, since cases like a `tool.describe` hook on the organization's tool descriptions are passed over silently. The note is found in two places within `/plugin`: the plugin's details and the **Errors** tab.